**Q: If the model extracts "National Aeronautics and Space Administration" and the gold label is NASA, I assume the claude-cookbooks knowledge graph eval marks that as a miss?**

No, that counts as a match when the gold entity is in the same document. The knowledge graph evaluation in Anthropic's claude-cookbooks repository canonicalizes names before comparing them. Canonicalization lowercases the name and maps known surface-form variants, meaning different written forms of one entity, through `data/alias_map.json`. That mapping turns "National Aeronautics and Space Administration" into "nasa".

An extracted entity is a true positive if its canonicalized name matches a gold entity, one of the hand-labeled reference entities, in the same document. The mapping covers known variants listed in the alias file.